**Are the feature lessons in Claude Academy's advanced MCP course theory only?**

*I assumed "Model Context Protocol: Advanced Topics" on Claude Academy just explains features and never walks through them. Am I wrong? I mainly care about roots.*

That assumption is off. In the part called "Core MCP features", each of the three topics gets a lesson with a walkthrough directly after it. The six items run in this order:

- "Sampling", then "Sampling walkthrough"
- "Log and progress notifications", then "Notifications walkthrough"
- "Roots", then "Roots walkthrough"

Roots is the last pair in that part, so look for it after sampling and after log and progress notifications. MCP in the part's title stands for Model Context Protocol.